**Where to begin when an MCP server misbehaves**

A developer who wants to call a Model Context Protocol (MCP) server's tools by hand, try its prompts and resources, and see its notifications as they arrive should open the MCP Inspector. This interactive UI works whichever transport the server uses, stdio or Streamable HTTP. Of the three levels of MCP debugging aids, it should be tried first, ahead of the server's own logs and the developer tools built into an MCP client.